**`agents/setup.sh` in the Sentry triage quickstart**

`./agents/setup.sh` provisions the Claude Managed Agents resources for the Sentry triage quickstart in `anthropics/claude-quickstarts`, and is run after `uv sync`:

```bash
uv sync
./agents/setup.sh --org <organization-slug> --project <project-slug>
```

It writes `sentry-config.json`, then `ant apply` creates the agent, environment and vault and writes `claude-lock.json`. Finally `oauth_setup.py` opens the browser for a Sentry consent. The `credential: validation status` line reports the result. A value of `invalid` points to the SSO/custom-scheme limitation, in which the organization rejects the user-bound OAuth token.